The Claude Academy course "Building with the Claude API" is organized into nine teaching modules, in this order:

1. Accessing Claude with the API
2. Prompt evaluation
3. Prompt engineering techniques
4. Tool use with Claude
5. RAG and Agentic Search
6. Features of Claude
7. Model Context Protocol
8. Anthropic apps - Claude Code and computer use
9. Agents and workflows

RAG stands for retrieval augmented generation. A final assessment comes after the ninth module.